**Q: My Claude Code plugin asks for a writing tone, and people keep typing random words. Can I give them a dropdown?**

Yes. In the plugin's manifest, `.claude-plugin/plugin.json`, the `userConfig` key declares the values Claude Code prompts for when the plugin is enabled. Add `options` to a field, and users pick its value from your fixed list:

```json
{
  "userConfig": {
    "tone": {
      "type": "string",
      "title": "Tone",
      "description": "Voice for generated replies",
      "options": ["neutral", "warm", "formal"],
      "default": "neutral"
    }
  }
}
```

Check your audience's versions before shipping this. Once any field declares `options`, users running Claude Code versions before v2.1.271 can't load the plugin at all, so the cost to them is larger than a missing picker.